Field surveyors dictate notes to a mapping assistant, then drive fifteen minutes to the next site. By the time they speak again, the stored conversation has lapsed and Claude processes the whole history afresh.

The cause is the TTL, the lifetime of a cache entry. Automatic prompt caching, enabled by a top-level `cache_control` field in the Messages API, defaults to 5 minutes, counted from the start of the request that writes or reads the entry. Adding `ttl` to that field extends it to 1 hour:

```json
{ "cache_control": { "type": "ephemeral", "ttl": "1h" } }
```

The longer lifetime costs more to write: 2 times the base input token price, against 1.25 times for 5-minute writes. On Claude Opus 5.6 that is $8 versus $5 per million tokens. If the last block carries an explicit `cache_control` with a different TTL, the API returns a 400 error.